**How to turn a research folder into a cited brief with Claude Cowork**

These steps follow the research use case in Anthropic's Claude Cowork product guide, where an analyst needs a two-page brief from three weeks of collected material.

1. **Connect the folder.** The guide's example folder holds articles, PDFs, screenshots and notes.

2. **State the reader and the decision.** The guide advises telling Claude Cowork who will read the brief and what decision it should support, since the topic alone is not enough.

3. **Request citations in the first prompt.** Retrofitting them, in the guide's word, is "painful." Its example prompt names product leads as the readers and includes the citation request:

```
I've connected the ~/Research/competitive-landscape folder. Read everything in it, then write a two-page brief for our product leads covering: (1) the three most important trends, (2) what each competitor is doing differently, (3) where we have the biggest gaps, and (4) two recommendations. Cite the source file for each claim. Save as competitive-brief.md in the same folder.
```

4. **If the folder is large, ask for the plan first.** The guide recommends having Claude Cowork share its plan before diving in, which lets you correct course early.

5. **Answer the clarifying questions.** Expect a question or two before work begins. The guide says Claude Cowork will usually ask about the audience, the length, or which sources deserve priority.

6. **Open the result.** What comes back, according to the guide, is a structured markdown brief saved in the folder you specified. Its inline citations link each point to the file it came from.